**Q: I run the firewall at our company and we're rolling out Claude Desktop. Which Anthropic domains do I need to open?**

Claude Desktop loads its application code and user content from Anthropic CDN hosts, so your firewall has to allow these:

```text
anthropic.com
*.anthropic.com
claude.ai
*.claude.ai
claude.com
*.claude.com
claude.app
*.claude.app
*.claudeusercontent.com
*.claudemcpcontent.com
```

The first four domains appear both bare and as wildcards, and the last two appear as wildcards only. If that is more wildcards than you want, a narrower list of named Anthropic hosts is available as an alternative. Whichever list you pick, also allow `hcaptcha.com`, `*.hcaptcha.com`, and `challenges.cloudflare.com`, the third-party hosts that serve browser checks such as the one at sign-in.